**Q: My understanding is that if `user_input` is left unset, an agent's fetch tool can still open links that people paste into their messages. Do I have that right for the Anthropic Terraform provider's agent list?**

Yes. The `anthropic_beta_agents` data source of the Anthropic Terraform provider includes a read-only `user_input` attribute that says whether URLs in the text of user messages may be fetched by the `web_fetch` tool. An unset `user_input` is reported as null, and null allows those URLs. The attribute belongs to `url_sources`, the object describing which sources contribute fetchable URLs, and its schema path is:

```
items.tools.agent_toolset_20260401.configs.web_fetch.url_sources.user_input
```